# Questions from an MDM administrator about Claude Desktop gateway single sign-on

These answers cover managed configuration for Claude Desktop when users sign in to an LLM gateway through an identity provider such as Okta or Microsoft Entra ID.

**Do I create one MDM key for each OIDC field?**
No. `inferenceGatewayOidc` is one key, and its value is a JSON string. Separate keys such as `inferenceGatewayOidc.clientId` are the wrong format. The in-app **Export** writes it correctly. For Okta, a macOS `.mobileconfig` payload contains:

```xml
<key>inferenceCredentialKind</key>
<string>interactive</string>
<key>inferenceGatewayOidc</key>
<string>{"issuer":"https://YOUR_ORG.okta.com","clientId":"YOUR_CLIENT_ID","redirectPort":53180}</string>
```

**Must sign-in go through the browser?**
Not always. `inferenceGatewayOidcAuthFlow` can run it through the OS identity broker. Entra tenants in GCC High or DoD use the system browser and not the broker.

**Another profile uses `external-idp`. Is that the same thing?**
It is equivalent. `inferenceCredentialKind: "external-idp"` is the **Identity provider sign-in (OIDC)** credential kind, and it pairs with `inferenceIdpOidc` and `inferenceIdpAuthFlow`. Those are also the keys for Amazon Bedrock identity provider sign-in.

**Should I migrate to it now?**
Only once every device runs Claude Desktop 2.7032.0 or later. Until then, keep `interactive` with `inferenceGatewayOidc`, which continues to work.

**Can an MDM key force users to sign in again after a set time?**
`inferenceSessionLifetimeSec` can't. Claude Desktop reads it only to decide when to show a re-authenticate banner, and nobody is signed out when it runs down. The real limit belongs at the identity provider, where it should apply to refresh tokens and count from sign-in. Give `inferenceSessionLifetimeSec` the same length in seconds so that the banner appears before users reach that limit.